A focused plan for collecting evidence is the output of one skill in the Microsoft Clarity Skills plugin made by Automations.app. To get there, the skill sets the scope of a Clarity website behavior audit and defines what counts as evidence and which metrics mark success. In the Claude marketplace listing, this skill is named clarity-audit-brief.